`/debug` is a Claude Code command, added in version 2.1.30, for having Claude help troubleshoot the current session. That release of Anthropic's agentic coding tool also added a reduced motion mode to the config, and it added token count, tool uses and duration metrics to the results of the Task tool. The `/model` command changed as well: it executes immediately instead of being queued.